**Maximum wait time for an MCP tool**

A maximum wait time is a cap that you build into an MCP tool that sends progress updates while it waits for work to finish. Progress updates are short messages reporting how far along the tool is. Claude Code's idle timeout only limits the gap between those messages, not the tool's total running time. Without your own cap, a job that never finishes leaves the tool sending updates, and Claude Code could wait for hours.